The context window of Claude Opus 5.5 is 1M tokens. Expressed as text, that is roughly 555k words or 2.5M Unicode characters. These conversions hold for the current tokenizer, which arrived with Claude Opus 4.7. Claude models from before that tokenizer fit more words into the same token count, about 750k words in 1M tokens, so the older ratio overstates how much text Claude Opus 5.5 can hold.